The Claude for Outlook add-in never sends mail or invites. Every draft lands unsent for the user's review, and the product is not recommended for unattended sending. Connectors, such as Microsoft 365, are separate from the add-in's own access, and some of them can send. Once the user selects the "Always allow" button for such a connector, Claude can send through it without asking. Certain actions still ask every time, such as sending mail through the Microsoft 365 connector.